The ad-manager skill in Anthropic's Small Business plugin sets a minimum for ad creative: Claude should generate at least the square and the vertical sizes. The skill gives two reasons. It says vertical placements are where most of the cheap impressions live, and it says a square image stretched into a vertical slot looks like a mistake.